A developer building a customer-support agent on a self-hosted Claude Managed Agents server restricts it to the company's own help center. He concludes that, with only one approved site, the agent's lookups never go anywhere but that site.

That conclusion is wrong for searches. Domain lists, set with `web_tools.allowed_domains` or `web_tools.blocked_domains`, limit what agents can read, but they don't limit search queries. Every query made with the `web_search` tool still goes to the search service that the inference provider uses, even when the allowed list holds a single domain. Those queries can carry text from the session. If the developer needs search queries to stay under his control, the alternative is to give the agent web access through his own MCP server instead.